**Q: Any checks to run when contributing to claude-for-legal?**

Yes, two validators. The workflow notes in the CONTRIBUTING.md of Anthropic's anthropics/claude-for-legal repository ask contributors to run both of these scripts:

```
scripts/validate.py
scripts/lint-tool-scope.py
```

According to the guide, they check the structural invariants that the plugin loader depends on. Running them is one of four workflow notes for people writing or editing a Claude for Legal plugin. The other three are to read the plugin's `CLAUDE.md` before editing a skill, to bump the plugin version on a material change, and to leave the shared guardrails in CLAUDE.md.